To have HR chats start from the team's own handbook and templates, a People team needs only a few minutes of one-time preparation in Claude. Access to the apps where policies live comes from connectors. A single place for reusable files and instructions comes from a project. Ready-made instructions for HR tasks come from the skills in the Human Resources plugin. Those three pieces, connectors, a project, and the plugin's skills, make up the setup for using Claude in HR.